Recurring funds for your own Claude-powered applications and agents can come from a subscription you already pay for. Link a Claude Console organization to the plan, and a fresh balance lands there each billing cycle; annual subscribers get it monthly instead. The balance can't be spent through a cloud platform. This benefit is the monthly Claude API credit included with Claude Max, Ultra, and Team plans.